Olga's script for halting agent jobs at a marketing agency prints "bad request" and exits. She logs only the status number, 400, and cannot tell what went wrong.

The script calls the Claude API's beta Stop Work endpoint, `POST /v1/environments/{environment_id}/work/{work_id}/stop`, which stops a unit of work in a self-hosted environment. That endpoint has two specific error codes, and both arrive with HTTP status 400: `claude_code_key_creator_not_member` and `organization_on_hold`. Since the status is identical, the number alone cannot separate them. The code is found in the response body, at `error.details.error_code`.

Olga updates the script to parse the body and log that value next to the status. She also keeps a fallback branch, because the endpoint, like any method, can return the general HTTP errors as well.